Before she commits to having Claude build her law tutoring site, Beatriz has three questions. Can she see it before anyone else does? Can it live at the web address she already owns? And what happens in six months when her prices change?

Macaly Cloud, a plugin in the Claude marketplace, answers each of them. Users can preview their work as they build, so Beatriz can check pages along the way. They can then publish it online and connect their own domain, which puts the site at her address. For later changes there are two routes: come back and update the existing project through Claude, or continue in Macaly's visual editor. When her prices change, she can either ask Claude to revise the project or make the edit in that editor.